**Two user messages back to back and a rejected thinking block**

Consider a Claude Sonnet 5.6 conversation that has two `user` messages in a row and has just been refused by the Claude API because its history was edited. Here the cleanup has to remove every `thinking` block. The same full removal applies if any message has `role: "system"`. A history with neither trait needs less: the block named in the error plus all later ones. In both cases the cleaned request is retried once. This procedure is the stripping recovery for the history-editing 400, "The block is bound to a different conversation".